`on_hold` is a flag in the Linked billing refresh sample code (Claude Platform OAuth, beta) that blocks sending a connection's refresh token again. A connection ties a customer's Claude organization to one of your user profiles. When a suspension ends, clear the flag only if `hold_reason` is `invalid_grant`; a `lost` hold stays. TypeScript, Java and PHP use `onHold` and `holdReason`, while C# and Go use `OnHold` and `HoldReason`. The Python fields:

```python
on_hold: bool = False  # True: the refresh token might have been used
hold_reason: str | None = None  # "lost" or "invalid_grant"
```